On a trivia-night app, Claude Opus 5.6 tallies team scores by running small scripts. A new teammate asks the developer whether anything from those runs is kept on Anthropic's side, and the developer guesses that it all vanishes once the response comes back.

That guess is wrong. The scripts run through Claude Platform's code execution tool, which gives Claude a sandboxed container, and container data is retained for up to 30 days. The feature is listed as not eligible for zero data retention (ZDR) and not eligible for HIPAA. Both statuses apply to calls to `/v1/messages` that include the `code_execution` tool, which means any request carrying an entry like this one from the Python SDK:

```python
tools=[{"type": "code_execution_20250825", "name": "code_execution"}]
```

The accurate answer for the teammate is a window of up to 30 days, with neither ZDR nor HIPAA eligibility for these requests.